# Auto mode in Claude Code: what it is and why it exists

Agentic coding tools run commands on a developer's behalf, so someone or something has to decide which commands may go ahead. In Claude Code that decision now falls by default to auto mode, according to "Running auto mode in production," an Anthropic article by Molly Vorwerck dated August 7, 2026. Under auto mode the user is not asked to approve every command the agent wants to run. A classifier evaluates each action and blocks the ones that look potentially harmful.

## The tradeoff it addresses

Anthropic frames the problem as speed versus safety. Reviewing every command keeps a human in the loop, but that oversight becomes the bottleneck once sessions stretch to hours or multiply in parallel. Skipping permission checks entirely is faster, and it is also how prompt injection, scope drift and the occasional deleted production resource get through. Anthropic's claim is that auto mode closes most of that gap.

## Anthropic's reported results

- In internal evaluations, the classifier caught more dangerous actions than developers did when they clicked through permission prompts by hand.
- The classifier's performance held up under third-party red-teaming.
- Because sessions pause less often, Claude works 9x longer between interruptions than under the previous default. This figure covers all Claude Code usage.

## Production accounts

To see how auto mode holds up in production, Anthropic spoke with teams at three companies: Nuro, Gusto and Garner Health. The article describes how and why those teams use auto mode as their daily driver to balance speed with safety in their production environments.